**Reading a "spend limit reached" message**

A developer blocked by a Claude apps gateway on v2.1.319 or later might see this:

```text
spend limit reached · resets Dec 1 · request an increase at https://go.example.com/claude-limits
```

"Dec 1" is the UTC reset date, shown for caps above `"0"`. If the developer is over more than one cap, that date belongs to whichever resets last. A zero cap gets no date, because resetting would not unblock it. The closing part, with the link for requesting an increase, appears because the admin set `admin.blocked_message`.